The loop of a tax form lookup agent on `claude-opus-5-5` assumes that a response ends in a tool call or an answer. One run ends in a `thinking` block instead, and the loop has no branch for it.

A response can stop on `max_tokens`, `model_context_window_exceeded` or `stop_sequence` shortly after a tool call or tool result. Its last block can then be a progress update (beta), the block type that normally carries Claude's note before a tool call. Here it stands in for the unfinished work. With Resumable Messages turned on, the response has no such block.

To continue, the loop does two things. It sends the assistant message back unchanged, final block included. It then adds a `user` message that holds a `tool_result` for each `tool_use` block in that assistant message.